**Isn't all compaction a history edit by definition?**

*A colleague says summarizing old turns always rewrites the prefix, so replayed thinking blocks are doomed.*

That overlooks on-demand compaction (beta `compact-2026-09-04`). It is the append-only form of both background compaction (summarizing while the conversation continues) and keep-tail compaction (summarizing old turns, keeping recent ones). The server summarizes the messages of an earlier request into a signed `compaction` block, and thinking in the kept turns stays valid.

This form is offered on the Claude API, Claude Platform on AWS, Google Cloud Vertex AI, Microsoft Foundry and Claude in Amazon Bedrock (`bedrock-mantle`). Models differ by platform: treat it as unavailable for unlisted ones, such as Claude Fable 5.2, Claude Mythos 5.2 and Claude Mythos 5.1 on Amazon Bedrock.